**My cost estimator multiplies both Claude cache fields by one "cached" discount, the same for every model. Fine?**

That approach has two errors. First, the two cache-specific fields in the Claude API `usage` object carry different prices. `cache_creation_input_tokens` counts tokens written to the prompt cache on this request, and those cost more than normal input, at a write premium of about 1.25×. `cache_read_input_tokens` counts tokens served from the cache, and those are billed at a reduced read price.

Second, the read price differs by model, so no single multiplier holds across all of them and the estimator needs a rate for each model you call. The third field, `input_tokens`, holds the uncached tokens and is charged at full price.